**Admin-provisioned skills missing after a slow start**

If a user with an existing connection opens the Claude add-in in Excel, PowerPoint, Word or Outlook and the organization's endpoint answers too slowly, none of the admin-provisioned skills are available until a later call succeeds. The allowance is 10 seconds, shared between obtaining the Microsoft Entra token (if one is used) and receiving the response. Setting up a new connection, such as first use or signing in again after a sign-out, is exempt. This is the bootstrap call limit in Claude for M365 deployments on third-party platforms.